`search_result` blocks, which give Claude your own content to cite, can enter a Claude Messages API conversation in two ways: directly in a user message, or inside a tool result returned by your custom tool. Both ways can be used in the same conversation. With citations enabled, Claude cites from either origin, and a single answer can cite both. Managed Agents differs, because it accepts these blocks only in tool results.